**How do I tell one Managed Agents agent which other agents it's allowed to hand work to?**

Set the optional `multiagent` field when calling `agents.create()` in Claude Managed Agents. It has this form:

```
{
  type: "multiagent_20261001",
  subagents: {type: "enabled", predefined_agents: [...]},
  workflows: {type: "enabled"}
}
```

The field defines two things. `subagents`, with its `predefined_agents` list, is the roster of agents that this agent may delegate to. `workflows` controls dynamic workflows, which are on unless you disable them, so leaving that setting alone does not turn them off. If you plan to use workflow runs, the agent's system prompt also needs a line added for them.